A ski resort's lift-status assistant runs on Claude Models on Google Cloud (Anthropic managed). Its developer read that organizations on Claude Platform can keep Anthropic's storage and still switch off review by Anthropic's staff, and he looks for the same route in his setup.

His platform offers a single route. On Claude Models on Google Cloud (Anthropic managed), and likewise on Claude Platform on AWS, using Enterprise Frontier Safeguards (EFS) is the only way to turn off Anthropic Human Review, the step where a small Anthropic team can review what automated safety monitoring finds. The option he read about is Enterprise Data Controls, in beta on Claude Platform.

EFS lets an organization bring its own storage and do its own review, and workspaces that use it always have Anthropic Human Review off. To proceed, the resort turns on EFS for the workspace.